**What exactly is in the transcript files Anthropic drops in our bucket with a Safety Case?**

In Enterprise Frontier Safeguards (beta), a Safety Case is Anthropic's request that your team investigate a set of messages. A Transcript is a readable JSON copy of one of those messages: your prompt plus Claude's response. To locate it, read `object_key` for that message in the Safety Case file.

The object carries these fields:

- `id`: the message ID
- `request` and `response`: the message in Messages API format, where `response` can be `null`
- `request_time`: when Anthropic recorded the message
- `organization_uuid` and `workspace_uuid`: the organization and workspace that sent it
- `source`: where the message came from
- `schema_version`: the version of the format

Write your parser so that a `null` response doesn't break it.